**Q: We want Claude's protocol draft delivered in Word, so I should upload our company template as a Word file too, right?**

No, the template goes in as Markdown. When you draft a clinical trial protocol with Claude, add your company's protocol template as a Markdown (.md) file. The output format is a separate matter that you set in the prompt, for example with this line:

```
Follow our template and save the draft as a Word document.
```

So the template you supply is a .md file, and the draft you ask for can be a Word document. After you confirm the endpoint and sample size assumptions, Claude can write the protocol using that template.